An edit request that names text to find but offers no replacement is valid input. It means the matched text should disappear from the file, leaving nothing where it stood. Handler code that demands a replacement value would wrongly reject such a request. In Python, a default of an empty string covers the case, where `tool_input` is the `input` of the `tool_use` block:

```python
replacement = tool_input.get("new_str", "")
```

The field in question is `new_str`, optional in the `str_replace` command of the Claude API memory tool, and the text that gets deleted is `old_str`.